**First day** and **Last day** are the two fields that set the date range on the **Analytics** page (in beta) of the Claude for Government tenant admin portal. Both are read as UTC days. Two limits apply to the range they define. It has to fall within the last 365 days, with today counted as one of them, and it can't begin before July 1, 2026.